Your observability platform can receive spans that come from the Claude API itself. They cover every model request and tool use that the API runs. They are one of two span sources, the other being the Anthropic SDK, through which OpenTelemetry on Claude Platform traces Managed Agents sessions, tool uses and Messages API requests. The spans sent by the API make up API tracing.